**Permission rules and a plugin's tools in Claude Code**

Permission rules in Claude Code apply to tool calls that Claude makes, and two ways of using a plugin count as tool calls. One is a call to an MCP tool provided by the plugin. The other is a Bash command that runs an executable from the plugin's `bin/` directory. Your rules govern both. Code that the plugin runs by itself, such as a hook or a monitor, is a different case that the rules don't cover.